An architectural-rendering assistant has a tool loop that looks up a handler by tool name and skips names it doesn't know. Claude launched a render, then called a tool named `wait`, the loop skipped it, and the next request failed.

That is the wait tool of async tools in the Claude Messages API, and its calls need a `tool_result` like any others. The message right after Claude's response has to answer every call of that response, ahead of any other content. A call with no result there, or with other content such as text before its result, returns the 400 error `` `tool_use` ids were found without `tool_result` blocks immediately after ``. The call at fault can be the wait call in the last response.

Answer it with one final result. The wait tool isn't a custom tool, so its calls can't be async.